**Does Claude plan the length of its answer around the `max_tokens` number I send? I assumed it would wrap up neatly as it got close to the limit.**

It doesn't, because the model never sees that number. In the Claude API, `max_tokens` is a backstop. Claude writes with no knowledge of the cap, and when the output reaches it, the response is cut off mid-thought and comes back with:

```json
{"stop_reason": "max_tokens"}
```

A cap of this kind gives you a truncated answer, not a tighter one, so it is a poor knob for tuning cost. To get shorter visible output, describe the exact output shape in the prompt. To get shorter reasoning, use the effort parameter. Leave `max_tokens` as a ceiling.